**Why converting note findings to FHIR needs no model**

Once a finding from a clinical note is labeled by whether it is present, when it applies and who experiences it, turning it into FHIR can be a fixed mapping. Those three labels are the assertion axes `presence`, `temporality` and `experiencer`, and they line up directly with FHIR, so no model has to be called. The conversion works deterministically on records that were validated earlier. This is how the FHIR export is specified in clinical-note-extract, a skill in the anthropics/healthcare GitHub repository.